After fifteen years reading immunoassay data, Ricardo trusts his own sense of what a result means far more than anyone else's. He is happy to offload the surrounding legwork, but he does not want an AI telling him what his numbers say.

The role he needs is "You in the middle", one of five described in the Claude Academy course AI Fluency for Scientists (beta). In it, the scientist keeps the one step where their judgment matters most and protects it. In the course's example workflow that step is interpreting the results, while the AI frames the question, searches the literature, plans and runs the analysis, and drafts the write-up. Ricardo would take the output of the analysis, interpret it himself, and pass his reading back for the draft. Accountability for the whole piece stays with him.